A concert-discovery app has an agent look up tour dates for any band a fan types in. The dates live on venue pages, band pages and regional ticket sellers, and the developer's list of permitted sites is out of date within a day.

Claude Managed Agents environments offer a second networking mode for jobs whose sites cannot be listed in advance. Under `limited` networking, `web_search` and `web_fetch` reach only the hosts in `allowed_hosts`. The other mode, `unrestricted`, needs no such list.

Its reach is wider than the web tools. `unrestricted` gives the whole sandbox full egress, meaning outbound network access, and not only `web_search` and `web_fetch`. Whoever owns the app should choose it knowing that, and should keep secrets and sensitive files out of that sandbox. The agent still needs both web tools set to `enabled: true` in order to search and fetch pages.